# Troubleshooting: features missing after `disableNonessentialServices` is set

This entry applies to Claude Desktop on third-party (3P), the app configured with an inference provider such as Amazon Bedrock. Each symptom below is the expected result of setting the managed-configuration key `disableNonessentialServices` to `true`. Its default is `false`.

**"There was a problem displaying content from" and a connector's name appear in a conversation.** The connector tried to show an MCP App widget, an interactive widget that connectors can display, and the key blocks that fetch.

**Every connector and website has a generic icon.** Icon fetches are blocked as well.

**A video in a slide deck doesn't play.** Videos on slides stop working while the key is `true`.

**Misspelled words aren't underlined.** The app needs a language's dictionary to underline mistakes in that language. On Linux, the key stops dictionary downloads. In version 20.24353.0 or later it also stops them on Windows, for the languages that Windows can't check itself.

**A Code session shows no status for a GitLab merge request or a Gerrit change.** The app doesn't read either status under this setting.

## Behavior that continues

GitHub pull requests are unaffected. To find the pull request for a Code session, the app looks up the session's branch name on the repository's GitHub host, using the user's own GitHub sign-in, and it does so even before the branch is pushed.

HTML files that Claude creates in the Claude tab keep opening as working pages. React files created there do the same in version 20.3155.0 or later, displayed without Anthropic's preview page.